**Machine-wide crash reports for Office, where? Investigating a Claude for M365 incident.**

Check under `%ProgramData%\Microsoft\Windows\WER`. Windows Error Reporting (WER) keeps one report for each crash or hang, and Microsoft Learn gives that location as the place where reports are stored. For the whole machine, open the archive folder:

```text
C:\ProgramData\Microsoft\Windows\WER\ReportArchive
```

A report can land in either of two folders, so an empty result here doesn't settle the matter. The other candidate belongs to the signed-in user, at `%LOCALAPPDATA%\Microsoft\Windows\WER\ReportArchive`. Get the time of the problem from the user first, since it is how you match a report to the moment Office crashed or hung during the Claude for M365 session.